# Lab exercise: extend a one-host environment without opening too much

**Setup.** This lab uses Claude Managed Agents (beta) and the Python SDK, with `client` as the SDK client. Begin from a cloud environment for a support agent:

```python
environment = client.beta.environments.create(
    name="support-agent",
    config={
        "type": "cloud",
        "networking": {
            "type": "limited",
            "allowed_hosts": ["help.example.com"],
        },
    },
)
```

The agent fetches help articles with `web_fetch`, which accounts for the single host. Order lookups happen in your application and need none.

**Task 1. Can the `networking` block be deleted to shorten the call?**
*Solution:* Keep it. A create request without it might end up `unrestricted`. State `limited` each time and name only the hosts the agent needs.

**Task 2. The environment's `packages` setting will list packages.**
*Solution:* Set `allow_package_managers` (Java, PHP: `allowPackageManagers`; C#, Go: `AllowPackageManagers`) to `true`, because listed packages require it. Understand what it opens: the package manager hosts include all repositories and paths on `github.com`, `gitlab.com` and `bitbucket.org`, where anyone can publish and sandbox code can upload.

**Task 3. `packages` lists nothing, but the agent installs a package while running.**
*Solution:* Leave the flag `false` and add just the needed registry hosts to `allowed_hosts`. Listed hosts accept any request from sandbox code; Go's module services are an exception to this setting.

**Task 4. After Task 2, does `web_fetch` gain `github.com`?**
*Solution:* No. Of the three settings of a `limited` environment (`allowed_hosts`, `allow_package_managers`, `allow_mcp_servers`), the last two add no hosts for web search and web fetch.

On Amazon Bedrock, some security settings are unavailable or default differently, so confirm those differences before repeating the lab there.